For each candidate speed-up looked at during an eval-based latency search on a Claude API workload, the report needs a name, what the change affects, a verdict, the measured figures and a remark. The verdict must be kept, dropped, can't tell or not tried; no fifth label exists. These five items are laid out as `Option | What it moves | Status | Result: seconds, quality, cost | Note`, the columns of the options table.